"Consistent today" and "consistent since I started watching" are different claims about the Access Transparency transparency log (beta), and only the second spans the time between your runs. Reaching it takes two habits. Run the verification job at least daily, or hourly if you like, against the Compliance API. Then have each run durably save the signed commitment it just verified, so the next run can compare against it. That saved item is the last verified checkpoint; fresh ones appear each time the log gains entries.